**We installed an MCP tunnel for Claude Enterprise and haven't touched it since. Can the tunnel client get too old, and how would I know?**

It can. The tunnel client's log then shows `is below minimum supported version`, and the usual fix is to upgrade to the latest release.

One exception applies. A research preview tunnel on a release before 3.0.0 follows the "Upgrading from research preview" procedure instead of the ordinary upgrade. To tell whether yours is a research preview tunnel, have an Owner open its page in claude.ai under **Organization settings > Tunnels**. The page of such a tunnel shows a **Beta** badge or **Beta token**, or it has no **Connect tokens** section.